Where your data ends up isn't certain right after you configure a workspace for Enterprise Frontier Safeguards (EFS), the beta feature, on Claude Models on Google Cloud (Anthropic managed). You picked your own bucket, but until the selection takes effect, Sealed Safety Data (the data that the **Sealed Safety Data storage** setting directs to your bucket) might be kept in Anthropic-managed storage. For that reason, whatever reaches the workspace during this interval has to be free of sensitive content and limited to test requests.